Quick setup of the Claude Code GitHub Action begins with the GitHub CLI (cli.github.com). Install it, sign in if you haven't already, and then start Claude Code in the repository you want to connect:

```
gh auth login
claude
```

At the Claude Code prompt, enter:

```
/install-github-app
```

If setup reports that the GitHub CLI lacks permissions, run the command it prints and start setup again. The repository must be on github.com, and you need admin access to it.